The bad actor ranking, produced by the batch mode of the breakdown-diagnosis skill in the Claude for Manufacturing plugin, has seven columns in each row. They are the asset, named in the plant's own vocabulary per the `## Plant context` block; total downtime minutes over a stated window; failure count over the same window; MTTR, the mean time from down to running again; the most common reason code with the share of events it accounts for; a recurring theme from close-out notes, where the notes support one; and history coverage.